A geometry estimate, in Anthropic's claude-for-manufacturing plugin, describes a part as the plant would make it, read from the customer's drawing. It lists the stock, the datums, every feature along with the tolerance that drives it, the setups and the operation list. The `quote-build` skill uses it in two ways: when no routing exists for that part and revision, it derives hours from the estimate, and when a routing does exist, it cross-checks that routing against the estimate.